An engineer runs a long-lived data pipeline agent, written in Go, on the Claude API. Slow jobs run as async tool calls, and compaction at a token threshold is in use for the conversation. His code tidies the history by overwriting an old job result with the newest one. A request then fails:

```text
The block is bound to a different conversation
```

The error concerns a thinking block, which holds Claude's reasoning. One cause matches his cleanup: an async tool call was still running when compaction took place, and it was edited or removed afterward.

He stops rewriting that part of the history. The call and its latest result stay untouched in `Messages`, the name that Go and C# use for `messages`. Any result that arrives later goes into a new block.